**The checklist that cannot certify behavior**

Beatriz leads a platform team and is drafting an approval form for assistant add-ons. If a package is signed, has public code and appears in a curated catalog, her form stamps it "verified safe."

For Model Context Protocol (MCP) servers, that stamp claims too much. No check proves what a server will do, and the protocol cannot guarantee that a server is what it claims or does only what it promises. A readable repository, signatures, an SBOM (software bill of materials) and a curated listing are provenance signals. They tell you who you are trusting, not that the trust is warranted.

Short of auditing and building every release yourself, you cannot verify behavior in advance. Beatriz should keep the checks, since vetting reduces the odds of a bad trust decision, and pair them with containment for local servers.